IP allowlisting adds one step to the network setup of the Claude Code self-hosted Agent Proxy, which is in public beta. When IP allowlisting is turned on, add the proxy's outbound address to the IP allowlist. The proxy is the machine or pod that carries the Anthropic API calls of the self-hosted runners pointed at it.